# A conversation about revoking an MCP tunnel setup token

Two engineers have just deployed a Claude Enterprise MCP tunnel with the **Setup token** option, in which the setup component adds its certificate authority (CA) to the tunnel through the beta tunnel certificate API.

**Noor:** The pods are up. Should we hold on to the token in case the install needs it?

**Daniel:** A running install doesn't use it. Anyone who has it can add or revoke a CA on the tunnel until it's revoked or expires, so we ask an Owner to revoke it under **Setup tokens** as soon as setup passes.

**Noor:** And then we're finished?

**Daniel:** Not yet. A CA that the token added survives the revocation. For each token, once, we revoke it, print every install's CA fingerprint, and have the Owner compare those with **Certificates** on the tunnel's page. Only a tunnel with no setup token ever created skips this.

**Noor:** By every install, you mean the running ones?

**Daniel:** Stopped ones count too, and so do installs that share a cluster or a host. On Helm, use each install's own name and cluster context. On Docker Compose, use its own deployment directory. A host that was added to another uses the first host's CA.

**Noor:** What about the forward proxy's CA?

**Daniel:** Don't expect it among them.

**Noor:** Suppose a listed CA matches nothing.

**Daniel:** We follow "Revoke an unused certificate" with an Owner. Its first job is to rule out an old CA that some install still serves. If we still can't explain the CA after that check, we also respond to a compromised tunnel. The Owner having revoked that CA doesn't change this.